**Which key type for Admin API calls on Claude Enterprise (claude.ai)?**

Use an Enterprise Admin API key, which is created in claude.ai. The Console Admin API key is the equivalent for Claude Console organizations, and a Claude Enterprise organization uses the Enterprise key in its place. The Admin API is Anthropic's interface for managing an organization programmatically, but the endpoints available differ by organization type. Of the core Admin API endpoints, Enterprise organizations can call those for members, invites, and organization info (`/v1/organizations/me`). They also get Enterprise-only endpoints, such as groups, custom-role reads, the Spend Limits API, and the Plugins API. Organizations on the claude.ai Team plan can't use the Admin API at all.